**Q: If I ask the Small Business plugin about my taxes, it jumps straight into tax-season-organizer, right?**

Not by default. In Anthropic's Small Business plugin, every tax request goes first to `/tax-prep`, which checks that the books are closed and reconciled and only then runs tax-season-organizer, the skill that prepares quarterly estimates and 1099 lists for an accountant. Direct use of the skill is reserved for cases where the owner says the period's books are already closed. Requests that qualify include "books are closed, now do the 1099s," "run the quarterly estimate off the closed numbers," and "just the contractor W-9 list."